A freelance bookkeeper who is curious about automation has Anthropic's browser-use-demo quickstart running and considers typing in her own username and password so that it can sign in to a website for her. She reasons that the browser is walled off from the rest of her computer. The demo does run its browser in a containerized environment, but the README's cautions apply even with that isolation. It tells users not to enter personal credentials or sensitive information, because the project is a demonstration tool. It also tells them to be cautious about the websites they visit, since some sites may have anti-automation measures. She should leave her login out and try a prompt that needs none, such as the README's example "Visit wikipedia.org and find information about artificial intelligence".